Seeing which teams are adopting Claude Cowork and which workflows are landing can be done at two levels of detail. For session counts and active users over various date ranges, admins use the admin dashboard. For activity broken out by user, invocations of skills and connectors, and daily, weekly and monthly active users (DAU/WAU/MAU) set next to existing Chat and Claude Code figures, the tool is the Analytics API. Anthropic added Cowork activity to both on April 9, 2026.